"Anthropic could not assume the verify role" is how the first failure message begins when an agricultural co-op's engineer activates a new Amazon S3 bucket for a crop-advisory chatbot. She had named a role `anthropic-efs-ingest`.

That message appears in `error.details.failed_checks` on the Claude Admin API's activate request for External Storage, the customer-owned storage of Enterprise Frontier Safeguards (beta). Three things need checking, in this order:

1. **IAM role names.** A new bucket whose roles have fixed names, such as `anthropic-efs-ingest`, fails the check. The remedy is to delete this External Storage, register a new bucket name, and use Anthropic's setup file.
2. **Origin of the setup.** If names aren't the cause, confirm it was created from Anthropic's setup file.
3. **AWS organization policy.** One might be blocking Anthropic.

Her case ends at step one.